**I logged a tool call's `block.Input` in Go expecting my arguments as ready values. The SDK parses those, doesn't it?**

It doesn't. On a tool call block in the Claude Go SDK, `block.Input` is a `json.RawMessage`: unparsed JSON, not a decoded value. Decoding is your job in a manual tool loop. Get the `anthropic.ToolUseBlock` variant through `block.AsAny()`, read the raw JSON with `variant.JSON.Input.Raw()`, and unmarshal it into a struct you define:

```go
switch variant := block.AsAny().(type) {
case anthropic.ToolUseBlock:
    var in struct {
        A int `json:"a"`
        B int `json:"b"`
    }
    if err := json.Unmarshal([]byte(variant.JSON.Input.Raw()), &in); err != nil {
        log.Fatal(err)
    }
}
```

After that, `in.A` and `in.B` are ordinary Go integers that your tool code can use.